**Q: Is my round 5 score comparable with my round 1 score, or does it drift as the loop goes on?**

They are directly comparable as long as every round ran the complete eval. That is the rule when hill-climbing a Claude-powered app, meaning changing it and rerunning a fixed eval round after round: run every case, at the chosen rep count (the number of repeated runs per case), each time. Every round writes its output to its own folder `vN/`, where N is the round number. Per-case rows go in `vN/results.jsonl`, and the aggregate goes in `vN/summary.json`. Because the set is the same throughout, any score in the history can be placed beside any other.